Retirement timing for a Claude model depends on the platform that serves it. Amazon Bedrock and Claude Models on Google Cloud (Google managed) decide their schedules themselves. Across the Anthropic-operated platforms, the Claude API among them, the model with retired status is Claude Opus 4.1, while Claude Opus 4.5 holds deprecated status there.